Victor, the account owner at a software firm, downloaded his organization's data export to build an inventory of last year's Claude setup. He searched it for the proxy's keys and for the request records, found neither, and wondered whether the download had failed.

The gap can be normal. An organization's data export can omit Agent Proxy key details and network events. Network events are the records that Anthropic can keep, on a best-effort basis, for requests through the self-hosted Agent Proxy in Claude Tag sessions and the sessions and Claude Tag routines they start.

The omission can also apply to Victor's firm, which used the self-hosted Agent Proxy earlier and now uses customer-managed encryption keys (CMEK). He can't conclude from the export alone that no keys or events exist, and he notes both as possibly missing from the inventory.